Helena organizes a yearly conference, and her volunteers all gather on one shared whiteboard. She wants a written briefing and a tidy grid of sessions and rooms to sit right where the volunteers already look.

If that whiteboard is a Miro board, the Miro plugin for Claude Code has a skill for each item. The /miro-doc skill writes documents on the canvas, the working surface of the board, so the briefing appears on the board itself. The /miro-table skill builds structured tables, which suits the list of sessions and rooms.

```
/miro-doc
/miro-table
```

Helena first connects her Miro workspace. She then gives Claude the board URL and says in ordinary words that she wants a briefing document or a table. The plugin loads the right skill automatically and takes care of board formatting, along with authentication and permissions.